**The docs call browser use a "toolset" rather than a tool. What's the difference, and how many actions come with it?**

The browser use tool on Claude Platform is an Anthropic-defined client toolset: one declaration that gives Claude a group of individual tools, called member tools. You put a single entry in the `tools` array of a Messages API request:

```json
{"type": "browser_toolset_20260801"}
```

That entry gives Claude 27 member tools by default. Examples are `navigate`, `read_page`, `left_click`, and `screenshot`. Four more become available when you enable the optional members. Anthropic defines the members, and "client" means that your application executes their calls against its own browser automation.